A systems administrator at a university lab, Tomás, had started drafting firewall rules to stop the desktop app on lab machines from sending crash and usage reports anywhere. Blocking traffic by hand felt fragile, and he wanted a supported switch instead.

Claude Desktop has one. Its operational telemetry, made up of crash reports and product analytics sent to Anthropic, is on by default, and it can be fully disabled through managed configuration. If Tomás's organization runs Claude Desktop on third-party (3P) mode and is managed from the Enterprise Admin Console, the Anthropic-hosted console found under **Organization settings** on claude.ai, he can disable it from the console instead. Either route turns the telemetry off completely. Even while it stays on, this telemetry holds no prompt or response content.